The Canvas API is the Zoom Video SDK feature that provides SDK-rendered video on Windows and Mac. It does not exist in the Linux version of the SDK, according to the `video-sdk/linux` skill in the partner-built Zoom plugin of Anthropic's knowledge-work-plugins repository. The skill states that a Linux developer must use the Raw Data Pipe instead and implement the rendering in their own code. It lists this as the first of its critical gotchas.